**`.vaultId(...)`: the builder method used on update**

`.vaultId(...)` on `CredentialUpdateParams.builder()` tells `credentials().update` which Claude Managed Agents vault (beta) holds the MCP credential being changed. The first positional argument of that Anthropic Java SDK call is taken by the credential ID. `credentials().create` is arranged differently and receives the vault ID in that first position.

```java
// createParams: CredentialCreateParams; newAuth: BetaManagedAgentsMcpOAuthUpdateParams
var credential = client.beta().vaults().credentials().create(vault.id(), createParams);

client.beta().vaults().credentials().update(credential.id(),
    CredentialUpdateParams.builder().vaultId(vault.id()).auth(newAuth).build());
```